# How to Look Up Scopes for a Zoom Scheduler Integration

The Zoom plugin for Claude keeps tables of Zoom API endpoints and their granular OAuth scopes, the permission strings tied to each endpoint, in its `granular-scopes.md` reference. These steps use those tables for a Zoom Scheduler app that manages events, creates links and reads reports.

**1. Start from the naming rule.** Scheduler scopes open with `scheduler:`. Each endpoint is listed with an unsuffixed scope and the same scope ending in `:admin`, and none has a `:master` form.

**2. Add the scheduled event scopes for the calls the app makes.** Getting an event takes `scheduler:read:scheduled_event`, patching takes `scheduler:update:scheduled_event`, and deleting takes `scheduler:delete:scheduled_event`. Listing events has a plural resource, `scheduler:read:list_scheduled_events`. "Get scheduled event attendee" has a separate scope, `scheduler:read:scheduled_event_attendee`.

**3. Cover links and shares.** The "Single use link" endpoint, filed under scheduling links, is listed with `scheduler:write:single_use_link` and `scheduler:write:single_use_link:admin`. "Create shares" is listed with `scheduler:write:share` and `scheduler:write:share:admin`.

**4. Include reporting and routing if needed.** "Report analytics" uses `scheduler:read:analytics`, and the Routing Forms endpoint "get routing response" uses `scheduler:read:routing`. Their variants are `scheduler:read:analytics:admin` and `scheduler:read:routing:admin`.

**5. Handle the team list through a schedule scope.** "List team" shares its scopes with "Get schedules": `scheduler:read:get_schedule` or `scheduler:read:get_schedule:admin`. The tables contain no scope named for teams in Scheduler, so an app whose scopes already cover "Get schedules" has the scope listed for "List team" too.